Claude Science (beta) code may run in the cloud instead of on your machine, where your organization permits it, while a local problem remains unfixed. Possible repairs are a reinstall of the Claude desktop app, an operating system update, or, for Windows users, enabling **Virtual Machine Platform** under **Windows Features** followed by a restart. Which one applies varies with the cause, so choose **See how to fix** on the desktop app notice that says **Code can’t run on this computer yet**.